**Worked example: finding each member's spending and limit with the Claude API**

Suppose a developer is asked two questions about an organization that uses the Claude API. What spend limit is in effect for each member? How much has each member spent so far this period? One endpoint, List Effective Spend Limits, covers both questions.

**Step 1: Find the reference page.** The developer opens the API reference on platform.claude.com and goes to the beta organization section, where the endpoint is documented on a page titled "Effective".

**Step 2: Note the method and path.** The request uses the HTTP method GET, and its path runs from `/v1` through `organizations` and `spend_limits` to `effective`:

```
GET /v1/organizations/spend_limits/effective
```

**Step 3: Match the listing to the questions.** For every member, the endpoint lists an effective spend limit, which answers the first question. It also lists period-to-date spend, the reference's term for spending so far in the period, which answers the second.

Because both values come from the same endpoint, the developer can set a member's spending beside that member's effective limit using this one listing.